An office manager at a small architecture firm is moving to a new role next month. Before she goes, she has to tidy the team's documents, bring her successor onto them, fix who can see what, and hand over the files she owns.

Zoom Canvas, a listing on the Claude marketplace, covers this kind of administration as well as writing. According to the listing, Claude connected to Zoom Canvas can manage data tables, organize files and pages, add collaborators, adjust sharing permissions and transfer ownership. Her chores line up with that list: organizing files and pages for the cleanup, adding a collaborator for her successor, adjusting sharing permissions for access, and transferring ownership for the handover. The listing says users "just describe what you need," so she would state each request to Claude in the conversation.